Log entries at a 3D-printing shop label each tool reply "interim" or "done", and the labels keep breaking down: some quick replies are complete, and some delayed replies about a slicing job are still incomplete.

One label is covering two questions. With async tools on the Claude Messages API, tool results differ in when they are sent and in whether they end the call.

- **Timing.** The first result sits in the `user` message right after the call. A late result is any later one for the same call.
- **Effect.** A running result has `status: "running"` and leaves the call open. A final result is any other `tool_result` block and ends the call.

The shop's instant acknowledgement is first and running, a mid-job note is late and running, and the finished outcome is late and final.

The pattern applies to custom tools, needs `{ "type": "wait_20261101", "name": "wait" }` in `tools`, and runs on Claude Opus 4.8 and newer models, such as `claude-opus-5-6`.